**Q: Where does the Small Business plugin save my choice of document format?**

In Anthropic's Small Business plugin, that choice is the document format preference, and it is set once during the onboarding skill, `smb-onboard`. The answer is stored in the Cowork session memory directory, inside a block headed `## Business context`, on the line named `Output preference`.

The layout of that block is defined in a separate file, `skills/smb-onboard/reference/onboard-checklist.md`, which is the place to check the block's exact format. The preference applies to documents meant to leave the conversation, such as proposals, job posts and hiring packets.